Thirty-one Zoom APIs appear under both of the classic OAuth write scopes for users, including Revoke a user's SSO token, Update a user's password, Delete a user and Create users. The Zoom plugin's OAuth reference in the anthropics/knowledge-work-plugins repository shows matching lists with different descriptions. `user:write` is "View and manage your user information", while the scope described as "View users information and manage users" is `user:write:admin`.